**I'm a portfolio manager and my firm doesn't have an LSEG data arrangement. I assumed the LSEG plugin for Claude was aimed at anyone in finance who adds it. Is that right?**

Not quite. The listing in the Claude plugin marketplace describes the LSEG plugin as designed for analysts, portfolio managers, traders and strategists "with active LSEG data entitlements." Portfolio managers are among the four roles it names, so your job fits, but the intended user also holds active entitlements to LSEG data. Without those entitlements, you fall outside the audience that the plugin is described as serving.